The owner of a small travel agency wrote a Python script that sends each customer question to Claude as a fresh request. On the second request, nothing from the first exchange seems to be available, including an earlier request to run her clock function.

This follows from how Claude's Messages API works. Claude does not store conversation history between API calls, so the developer manages the history manually. That holds in tool-enabled conversations too, where requests include a `tools` parameter describing functions Claude can call.

Her script needs one `messages` list that grows through the conversation. It appends each user message, appends each assistant reply, and passes the whole list as `messages=messages` in every `client.messages.create()` call. A reply is stored in full like this:

```python
messages.append({
    "role": "assistant",
    "content": response.content
})
```